**Q: My app queues pending calls from agent threads and answers them later. Is it safe to assume a call from a workflow run's thread stays answerable until I get to it?**

No. In Claude Managed Agents (beta), the server archives the threads of a dynamic workflow run on its own schedule: when the run ends at the latest, and possibly earlier. A thread that is still running, or still waiting on your client, is stopped first and then archived. From that point, any call it made that was waiting for your answer is void.

Since this can happen mid-run, don't tie your queue's cleanup only to the run's end. An archived thread has status `terminated`, so drop its queued calls when `session.thread_status_terminated` for that thread appears on the primary stream.